A scientific literature service lets an agent cross-check thousands of papers with many background workers. Midway through a job, the developer wants to add a spending ceiling to the running session.

In Claude Managed Agents (beta), a session budget caps a session's spend, including workflow runs, which are background executions of a program that the agent writes to run many agents. It must be set when the session is created and can't be added to an existing one, so the ceiling has to go on the next session. The amount is in cents: "500" is $5.

When the session reaches its budget, runs pause. Runs paused by the budget resume once it is raised or removed, unless an interrupt also paused them. Workflow runs require the `multiagent_20261001` type, which Amazon Bedrock doesn't offer.